**Distributing a marketplace without users' git credentials**

Adding a private git-hosted marketplace in Claude Code normally depends on the credentials held by each user's machine. An organization on a Team or Enterprise plan has another route that leaves those credentials out: claude.ai can read the repository itself, through the organization's own GitHub or GitLab connection. This route is called organization sync, and it lives under **Organization settings**, in the **Marketplaces** tab or page. Expect tighter rules on the repository than the add command imposes.